Midway through a long refactor, a game programmer wonders whether he can toggle the view of changes while Claude is still busy, or whether he has to wait. With Claude Code's built-in `diff` mod, that depends on the layout. In the fullscreen layout the pane docks beside the transcript. From the first docked open to the end of the session, `/diff` runs at once, even while Claude is working, and its transcript line (`Diff panel shown` or `Diff panel hidden`) follows when the turn ends. Without the fullscreen layout, `/diff` waits for the turn to end.

If he forgets how to dismiss the docked pane in his terminal, its header says `/diff to close`, provided the header has room and the prompt has the keyboard.